Findings ranked by severity and potential impact are the final request in one example of asking Claude to review code for security. Before that, the request asks whether OWASP Top 10 vulnerabilities or vulnerable dependencies are present, and leaves a bracketed placeholder for describing the code. Every issue is to come with a Critical/High/Medium/Low rating, line numbers or function names, an explanation, a fix and best practice guidance. Categories to check include cryptographic failures, broken access control, authentication and authorization issues, and injection flaws. This is the example prompt in Anthropic's "Skills explained" guide, dated March 5, 2026.